**Adding a third agent to an MCP server that two agents already use**

When two agents in self-hosted Claude Managed Agents already reach a ticketing MCP server and a third needs it, the new agent goes through its own round of setup. Its developer first puts the MCP server on that agent's definition, then asks for the authorization server to admit it. Next comes a vault holding a credential of type `wag`, and last a look at what the creation call returned. This per-agent routine is how access is given with workload authorization grants, which are in beta.